**My streamed Messages API call with web search and code execution sits silent for ages, then the Python client times out. What timeout should I set?**

Raise the read timeout. With server-side tools, one streamed call can spend many minutes executing tools in the sandbox before the first token arrives. The June 25, 2026 Claude Cookbook agentic search harness sets it to 60 minutes in the `anthropic` Python SDK:

```python
import anthropic

client = anthropic.Anthropic(
    max_retries=20,
    timeout=anthropic.Timeout(5.0, read=3600.0, write=600.0, pool=600.0),
)
```

The value `read=3600.0` does not cap the whole response at an hour. When you stream, the read timeout is a per-event ceiling, so it only matters for the gap before the first event shows up.